**Summaries move from the SDK into the API**

TypeScript and Ruby applications once let the Claude SDK's tool runner summarize a conversation by making an additional call from the client. After the upgrade to API version `2026-10-21`, that mechanism is gone from the tool runner in those two SDKs. The summarizing happens within the Claude API itself, with no extra client request. This replacement is called server-side compaction.